**Channel (Claude Code)**

A channel is an MCP server that pushes events into a running Claude Code session. MCP servers are one of Claude Code's extension points, and this kind lets Claude react to things that happen while you are away from the terminal. A channel can be two-way: Claude reads an inbound event and sends its reply through that same channel. The channels research preview includes Telegram, Discord, and iMessage.